Some authentication errors in Claude Code GitHub Actions call for a look at the cloud account and not only at the workflow file. With Amazon Bedrock, Google Cloud's Agent Platform, or Microsoft Foundry, you configured your cloud to trust the workflow's OpenID Connect (OIDC) token. Compare the repository where the action runs with what that setup specifies, and confirm an exact match. The setting to inspect is the trust configuration's repository condition.